# Questions and answers: git and GitHub messages in Claude Code

**Claude Code says `git could write through a symbolic link in it`. What should I change?**
Check whether you turned `.git/index`, or any entry in `.git/objects`, into a symlink (a file that points to another location). If you did, put a copy of the link's target in its place. This fix is on your own machine, inside the repository's `.git` folder.

**Can my GitHub organization's security controls stop Claude?**
Yes. Claude Code has a distinct message for each of three controls:

- An IP allowlist: `Your GitHub organization has an IP allowlist that is blocking Claude`
- Single sign-on: `Your GitHub organization requires single sign-on`
- A Conditional Access policy in Microsoft Entra ID: `Your GitHub organization's identity provider (Microsoft Entra ID) has a Conditional Access policy that is blocking Claude`

**I got a message about a GitHub App preflight. Is that an organization block too?**
Not when it reads `The GitHub App preflight failed transiently (network or service hiccup) — retry in a moment to start from GitHub instead`. That text signals a temporary network or service problem, and the remedy is to try again shortly.

**How do I tell these apart quickly?**
Look at what the message names. A symbolic link points to the local `.git` folder. `Your GitHub organization` points to a control set for the organization. The word `transiently` marks the case that calls for a retry.

**Do these messages apply outside the terminal?**
They do. The Desktop app and cloud sessions wrap the same Claude Code CLI, so the errors apply there as well.